**`SDL_UpdateYUVTexture` for Zoom raw frames**

`SDL_UpdateYUVTexture` uploads each YUV420 frame to the texture in the SDL2 example of the Zoom plugin's Video SDK Linux guide, found in Anthropic's knowledge-work-plugins repository. The Y buffer is passed with `width`, while the U and V buffers are each passed with `width / 2`. Rendering follows in three calls: `SDL_RenderClear`, `SDL_RenderCopy` and `SDL_RenderPresent`.

```cpp
SDL_UpdateYUVTexture(texture_, nullptr,
                    (Uint8*)data->GetYBuffer(), width,
                    (Uint8*)data->GetUBuffer(), width / 2,
                    (Uint8*)data->GetVBuffer(), width / 2);
```